**Q: Won't our Claude Enterprise MCP tunnel go down if the setup token is revoked? I planned to keep it alive for as long as the tunnel runs.**

A running install has no need for the setup token, so keeping it valid gains you nothing at run time and leaves a risk open. Until the token is revoked or expires, anyone who holds it can add a certificate authority (CA) to the tunnel or revoke one. If your HTTP forward proxy intercepts TLS, it can read any setup token too.

Revoke the token as soon as setup passes. Ask an Owner to do it under **Setup tokens** on the tunnel's page, and then check the tunnel's CAs, because revocation leaves in place any CA that the token added.